Building workflows, activities or workers with a Temporal SDK is covered by a dedicated skill in the Temporal plugin on the Claude marketplace. Whether the application is written for Python, TypeScript, Go, Java, .NET, Ruby or Rust, the skill is described as handling its development, debugging and management. That skill is named `temporal-developer`, one of four that the plugin includes.